# A mentoring conversation about counting Claude tokens before a request

Priya had just joined a team whose Claude application runs on Google Cloud, and she brought her questions to Tomas.

**Priya:** I want to know how large a prompt is before we send it. What does Claude Platform give me?

**Tomas:** Token counting. The endpoint is `/v1/messages/count_tokens`. It takes the same structured inputs as message creation, with a few exceptions such as the MCP connector, and replies with an estimated `input_tokens` total.

**Priya:** I see two Google Cloud offerings. Does it matter which one we have?

**Tomas:** For model coverage, it doesn't. Claude Models on Google Cloud (Anthropic managed) and Claude Models on Google Cloud (Google managed) both make token counting available for the Messages API on all models.

**Priya:** We also have a prototype on Managed Agents. Can it do the same check?

**Tomas:** No. Token counting is not available in Managed Agents. Measuring a request ahead of time belongs to the Messages API.

**Priya:** Our integration inventory has columns for data handling. What goes in them?

**Tomas:** Put `/v1/messages/count_tokens` as the applicable endpoint. Under HIPAA, write "eligible." Under zero data retention, write "eligible, restrictions apply to Covered Models." Keep that second clause, because the zero data retention status is incomplete without it.

**Priya:** Will all these extra calls use up our message rate limit?

**Tomas:** They won't. Token counting is free, and its requests-per-minute limit, set by usage tier, is independent of the limit for message creation.